A build engineer is cautious about scripts that take an output path. She imagines a typo sending the Claude Security plugin's patch files into her source tree, with a `.gitignore` dropped into a folder where it does not belong.

The Claude Security plugin for Claude Code guards against this in `patch_artifacts.py`, the script that renders patch files and notes from the fix job's working record. The script refuses to write anywhere but a `patches/` directory inside a `CLAUDE-SECURITY-<timestamp>` report folder:

```
CLAUDE-SECURITY-<timestamp>/patches/
```

The plugin's patch specification gives the reason: the restriction exists "so a mistaken path never gets an arbitrary directory fenced with a `.gitignore`." If the path she feared were passed in, the script would refuse, and the remedy would be to correct the path and rerun it.